**Session ownership in the claude-cookbooks Kubernetes gateway**

The gateway in the Tier 3 Kubernetes (pod-per-session) hosting example for the Claude Agent SDK, found in Anthropic's claude-cookbooks repository, is a FastAPI service that creates agent pods and routes messages to them. It also enforces per-tenant session ownership. Every bearer token listed in `GATEWAY_TENANTS` maps to a tenant. The tenant that creates a session becomes its owner, and any other tenant gets a 403 on that session. The deployment steps create the token map as a secret:

```bash
kubectl -n claude-agent create secret generic gateway-tenants \
    --from-literal=GATEWAY_TENANTS="$(openssl rand -hex 16):tenant-a,$(openssl rand -hex 16):tenant-b"
```